**Briefing: why quality words hurt UGC avatar edits in QuickDesign**

**Subject.** The QuickDesign skill, found in the quickdesign plugin of the GitHub repository anthropics/claude-plugins-community, gives Claude guidance on preserving grain and photographic quality when it edits an avatar, meaning a selfie or similar photo supplied for a UGC (user-generated content) ad.

**The problem.** The skill reports that `nano-banana-2` tends to "improve" an image whenever it regenerates one. The model raises perceived sharpness, adds professional studio lighting, smooths skin and strips out the tells of a phone selfie. For UGC, the skill says, this kills the authenticity that makes the ad work.

**Words to leave out.** Claude is told not to add quality-upgrade language to these prompts. The listed terms are "photo-realistic", "high-resolution", "8K", "high definition", "studio quality", "professional photography", "sharp focus", "perfect lighting" and "magazine cover quality".

**A phrase with a specific warning.** "Photo-realistic Instagram/TikTok creator clip aesthetic" may sound like a request for a creator look, but the skill says that it alone causes regeneration. `nano-banana-2` responds by re-rendering the picture to match its notion of a TikTok aesthetic.

**What to write instead.** The prompt should anchor the look to the avatar itself, which prompts refer to as `@Image1`. The skill offers these lines:

```
Match the lighting, grain, and casual phone-selfie quality of @Image1 exactly
```

```
Preserve the existing photographic quality and color cast of @Image1
```

```
Lo-fi creator-selfie aesthetic — same as @Image1
```

Each line points at the existing photo as the standard to match rather than naming a higher level of polish.